A telemetry destination set to `metadata_only` can still have a per-span content size limit on record, because the destination retains that number in this mode. The retained limit applies once the destination's `traces.content_mode` is `content`. In the Anthropic Terraform provider, the `anthropic_telemetry_destination` data source shows this limit as `traces.max_content_bytes`.